A graduate student left her laptop shut for five weeks of fieldwork. Back at her desk, she tried to reopen a data-cleaning job that Claude Code had been running in the background, and nothing resumed.

She had met Claude Code's refusal for a background session with no conversation left. The message begins:

```text
This session's saved conversation is no longer on disk
```

It appears when two things are both true: the session ended while the background service was off, and transcript cleanup, which removes old saved conversations, has since deleted this one. Opening such a row normally resumes the saved conversation. With nothing to resume, Claude Code v2.1.248 and later refuses instead of running the original prompt again without asking. The message names her two options: `claude rm <id>` removes the row, and `claude respawn <id>` runs the original prompt again.